**Q: I'm new to this. Can Claude put an HTML page on our SharePoint site, and does it check with me first?**

Yes, it can publish one in Claude Desktop 19.9903.0 or later, using the local Microsoft 365 connector. Claude saves the file in the site's pages library with `sharepoint_upload_file` or `sharepoint_update_file`. The site's owner may first have to allow HTML files in that library.

Whether Claude asks depends on `toolPolicy`, the approval settings in the connector's entry. An `"allow"` for either tool, given by name or through `"*"`, lets Claude publish without asking. That includes an `"allow"` your administrator set earlier, which gains this effect when the device updates.